**Very long outputs in batches after leaving Sonnet 4.6, 5, 5.5, or Haiku 5.5**

Jobs that ask for very long outputs need a look when their model changes to Claude Sonnet 5.6 (`claude-sonnet-5-6`). For teams migrating off Claude Haiku 5.5 or off Claude Sonnet 4.6, 5, or 5.5, the ceiling to respect is 128,000 output tokens, and the requests that it governs are batch requests. A batch request configured for more than that must be reduced.